Fatima has inherited forty Claude prompt templates at a publishing company and has time to restructure only some of them. She needs a way to decide which ones deserve attention first.

XML tags, named delimiters such as `<manuscript>` and `</manuscript>` placed around a piece of content, are most useful in four situations:

- The prompt includes large amounts of context or data.
- The prompt contains multiple distinct types of content.
- The boundaries between different sections should be obvious.
- Interpolated content, inserted through a template variable, might be confused with the instructions.

Her copyediting template meets all four: it inserts a long chapter and a style guide, and the chapter's own sentences could be mistaken for directions. She tags each input separately there first. Her one-line templates can wait, because simple prompts might not improve dramatically.